Before a weekend hackathon, a student named Oluwaseun is checking his tools. He expects to revise his team's screens many times through Claude and has two questions: what he must sign up for, and whether heavy use will hit a cap partway through.

For the Subframe plugin in the Claude marketplace, the listing answers both. A Subframe account is required, so he should create one before the event. On usage, the listing states: "No limit on MCP tool calls, on every plan." MCP tool calls are the calls made to the plugin's tools, such as `design_page` or `edit_component`. Because the statement covers every Subframe plan, the number of those calls is not capped whichever plan Oluwaseun is on. The statement concerns MCP tool calls specifically.